Before shipping an incompatible redesign of a Model Context Protocol (MCP) add-on, Jonas reaches for a habit from REST APIs: append a version suffix to the name and publish it as something new.

MCP extensions handle this differently. Each one has an extension identifier in the format `{vendor-prefix}/{extension-name}`, and breaking changes keep that identifier. A new identifier, such as `io.modelcontextprotocol/my-extension-v2`, is used only when old and new behavior must coexist under one protocol revision.

Unless Jonas has that need, he leaves the name alone. If his extension is Experimental or Beta, he should add or increment a `revision` string in its settings object so that peers can detect a mismatch. If it is Stable, the change waits in `draft/` and takes effect with a new core protocol revision.